**Browser automation in Claude Code with the Stagehand plugin**

Stagehand is a plugin in the Claude marketplace that adds browser automation to Claude Code. With it, a person controls a web browser through natural language, and the plugin's stated purposes are automating web tasks, extracting data and navigating websites. It is powered by Browserbase and works with two kinds of browser: local Chrome, and remote sessions.

The marketplace listing names five actions that a user can carry out without leaving the conversation with Claude: navigating pages, filling forms, clicking buttons, extracting data and taking screenshots.

Underneath the plain-language interface is a CLI-based command called `browse`. The plugin uses it in what the listing calls a structured snapshot workflow, which has four steps:

1. Open a URL.
2. Capture the page's accessibility tree, a structured description of the elements on the page, to get element references.
3. Interact with those elements.
4. Verify the results.

The second step links a request to the page itself. Filling a form or clicking a button means acting on a particular element, and the references taken from the accessibility tree identify the elements that the third step works on. The workflow does not end at the interaction, because its last step checks the outcome. A Claude Code user therefore describes the task in ordinary words, while the `browse` command and the snapshot workflow operate under the hood.